**Zoom RTMS media types and the bitmask**

The partner-built Zoom plugin for Claude, kept in the GitHub repository anthropics/knowledge-work-plugins, includes an RTMS skill. One of that skill's reference files, `skills/rtms/references/media-types.md`, documents the data formats of the five kinds of stream that Zoom RTMS carries: audio, video, transcript, chat and screen share.

Each media type has a numeric value, and the values form a bitmask, meaning that several types are combined into one number with bitwise OR. Each type also has its own event name.

| Type | Value | Event | Content |
|---|---|---|---|
| Audio | 1 | `audio` | PCM audio samples |
| Video | 2 | `video` | H.264 encoded frames |
| Screen Share | 4 | `sharescreen` | Separate from video |
| Transcript | 8 | `transcript` | Real-time speech-to-text |
| Chat | 16 | `chat` | In-meeting chat messages |
| All | 32 | all events | All media types |

An application that wants sound and its transcription computes `1 | 8`, which is `9`. The plugin's reference writes this in JavaScript as follows:

```javascript
const mediaTypes = RTMSManager.MEDIA.AUDIO | RTMSManager.MEDIA.TRANSCRIPT;  // 9
```

Two points in the table deserve attention. First, screen share is not a kind of video in RTMS. It has its own bit and its own `sharescreen` event, and it uses msg_type 16 where regular video uses msg_type 15.

Second, transcript and chat share a format. Both arrive as JSON text with content type 5, named MEDIA_CONTENT_TYPE_TEXT. A transcript message carries the fields `user_id`, `user_name`, `text`, `timestamp` and `is_final`, and `is_final` is true for finalized segments.